**Iterating streams and pages in the Anthropic Go SDK**

*I'm new to the Go SDK. Is there an iterator for streamed responses and paginated lists, and what happens if the server sends an event type the SDK doesn't know?*

There is. Version 1.79.0 of the Anthropic Go SDK, from 2026-10-07, added `All()` iterators in two places: SSE streams (server-sent events, the format used for streamed responses) and auto-pagers for paginated lists. You need 1.79.0 or later to call `All()` on either.

For unknown events, version 1.83.0 (2026-10-20) changed the client so that it yields server-sent events whose event names it doesn't recognize. Code that loops over a stream on 1.83.0 or newer should therefore be ready to receive an event with an unfamiliar name.